Before rolling out an AI tool to her sellers, a sales enablement lead has a basic question. How would it know which deals are open, who the customers are, or what the weekly report should look like?

That setup is one of the topics in Anthropic's on-demand webinar "How Anthropic's sales team run their week with Cowork." The session covers how to set Claude Cowork up for sales by wiring up three things: connectors, context, and skills. The purpose is for Claude to know the team's pipeline, its accounts, and the report formats its leadership expects. The same webinar shows workflows used at Anthropic, including a Friday forecast pulled from Salesforce and BigQuery and a daily briefing assembled before the first meeting.